**Questions and answers for Claude apps gateway and Enterprise administrators**

Claude Code 2.1.319 (November 6, 2026) brought several additions for people who administer a Claude apps gateway or an Enterprise organization.

**Does a Bedrock guardrail header in managed settings reach Amazon Bedrock through the gateway?** No, the gateway doesn't forward it. The release added a warning to the start-up log when managed settings name a guardrail in a header and none of the `bedrock` upstreams sets a `guardrail`.

**Why does the gateway warn about base URL variables in its environment?** That startup warning was added in 2.1.319. Version 2.1.321 (November 9, 2026) then changed Bedrock, Vertex and Foundry upstreams to ignore the `ANTHROPIC_*_BASE_URL` variables there. To use another endpoint, set `base_url` on the upstream.

**What else triggers a warning at start-up?** The release added one for upstreams that mix AWS GovCloud with others. Another covers a case where a custom model id, listed by name in one policy, is also allowed by a different policy's `availableModels`. Ahead of Claude Desktop's November 10 change, warnings were also added for policies that lack `desktopHome` and depend on `coworkTabEnabled: false` or `chatSessionRetentionDays`.

**A developer is in two groups with pooled budgets. Can I choose which pays first?** Yes. The gateway settings `admin.pooled_conflict_rule` and `admin.pooled_priority_order`, both added in 2.1.319, determine it.

**Where do I find Claude Tag's model defaults?** For Enterprise organizations with Claude Tag connected, the release added a Claude Tag row to the Models admin page. The row links to the place where those defaults are managed.